**A neutral check in the merge queue**

GitHub treats a neutral check result as passing, which matters when you use Claude Approvals with a merge queue. Suppose the most recent evaluation of a pull request ran while the approval policy was observed rather than enforced. The commit that the queue creates for it then normally gets a neutral result in place of the usual pass titled **Stamped for merge queue**. The sign of this case is the prefix **(observe mode)** at the start of the check's title.